**Q: Hi all, our Claude Enterprise cost report comes back fine, but `model`, `product` and a bunch of other fields are null on every row. Is our data broken?**

That is expected when you haven't asked for a breakdown. Every result row from the legacy endpoint `GET /v1/organizations/analytics/cost_report` includes eleven dimension fields: `claude_tag_category`, `claude_tag_user_id`, `context_window`, `cost_type`, `inference_geo`, `model`, `product`, `rbac_group_id`, `slack_channel_id`, `speed` and `token_type`. Each stays null unless its dimension is listed in the `group_by[]` query parameter.

Grouping doesn't rule out nulls. For example, `model` can be null for code execution, and `token_type` is filled only when `cost_type=tokens`. Access requires a Claude Enterprise plan and a `read:analytics` key, and new integrations should use `GET /v1/organizations/analytics/cost`.